**Workspace requirement: data retention**

A workspace on Claude Platform must retain data in order to have a customer-managed encryption key (CMEK) attached through the Admin API. That is the requirement. There is also a recommendation: pick a new workspace. The reason is that whatever data the workspace already holds stays under Anthropic's key. Choose the workspace with care, since attaching a key can't be undone.